**Question:** How far off can a savings forecast for prompt cleanup be? I want a real example before I promise numbers on our Claude agent.

**Answer:** One measured case missed completely. The agent's dated opening prompt forced plan files, a re-read after every edit and a full test suite after every change. In audit it looked like an obvious win, and the point prediction for the cleaned version was a cost cut of about 32%. The cleaned opener saved nothing. Both cleanup cells (the configurations run with cleanup edits) came in above the ceilings of their 80% cost intervals, which had been registered in advance. They did sit inside the original configuration's own run-to-run cost spread, so read the result as no savings, and not as a proven increase.